Sales have fallen 30% on Beatriz's team, and as regional director she needs a one-page decision report. Her first request to Claude returned an analysis built entirely around one underperforming rep, which she suspects is only part of the picture.

Process steps, meaning specific steps in the prompt for Claude to follow, keep the analysis from settling on one potential cause. For a drop in sales performance, the prompt should guide Claude through five areas: market metrics, industry changes, individual performance, organizational changes, and customer feedback.

```
Write a one page decision report on why our sales team's performance dropped 30%.

Follow these steps:
1. Examine market metrics
2. Review industry changes
3. Examine individual performance
4. Consider organizational changes
5. Review customer feedback
```

Individual performance stays in the analysis as one of five areas that Claude is asked to examine.